**Our invoice-tagging job is switching to Claude Sonnet 5.6 next sprint. Which effort level should the first test run use?**

Use `low`. Thinking is the reasoning that a Claude model does before it responds, and on Claude Sonnet 5.6 it is always on. That reasoning can add cost and latency to a request, and starting at `low` effort limits both. In the Claude API, effort is set through `output_config.effort`:

```json
{
  "output_config": {"effort": "low"}
}
```

Don't plan on a thinking-off setting for this model. If your job still sends `"thinking": {"type": "between_tools"}`, which only Claude Sonnet 5.5 accepts, Claude Sonnet 5.6 answers with a 400 error. Remove the `thinking` parameter and let the effort level keep thinking small.